**Cloud Logging has no entries for Anthropic touching the Cloud KMS key we gave Claude. Is something broken?**

The likelier explanation is a logging setting. Cloud KMS Data Access audit logs are off by default in Google Cloud, and until they're enabled, Cloud Logging doesn't record Anthropic's use of your key. Empty logs are therefore expected if nobody turned them on.

For customer-managed encryption keys (CMEK) with Google Cloud KMS, turn on both Data Access log types for Cloud KMS: Data Read and Data Write. This is a prerequisite that belongs ahead of key creation, so on any future CMEK setup for Claude, enable both logs before you begin.